**Q: What's the bare minimum I have to put at the top of a Claude Code subagent file? Does the name have to match the filename?**

A subagent file begins with YAML frontmatter between `---` markers, and just two fields there are required: `name` and `description`. The `name` is a unique identifier of up to 256 characters, and the filename can be something else entirely. Hooks receive the name as `agent_type`. Keep colons out of it, because `:` is reserved for plugin-scoped identifiers like `my-plugin:reviewer`. The `description` tells Claude when it should hand work to this subagent.

```markdown
---
name: code-reviewer
description: Reviews code for quality and best practices
---

You are a code reviewer.
```

The Markdown after the closing `---` becomes the subagent's system prompt.